**What do `--save` and `--from` do in axt-verify, and are they worth wiring up?**

They let you build the strongest evidence you can hold about the Access Transparency transparency log (beta): your own record of what it said on a given day. A checkpoint is the signed statement committing to all log entries so far. `axt-verify --save FILE` writes the checkpoint that a run verified, verbatim. Passing `--from FILE` on a later run forces the log to prove that it still extends that checkpoint.

Copy saved checkpoints into storage you control, daily for example. Months afterward, a consistency proof starting at the archived checkpoint's tree size must still lead to whatever checkpoint the log serves. If it doesn't, verification fails. For an archive whose signing key has rotated out, use `--from-trusted`.